**Briefing: matching operation IDs to paths in Zoom Contact Center**

An operation ID is the identifier given to each method-and-path pair in Zoom's API Hub OpenAPI document. The Contact Center reference in the rest-api skill of the partner-built Zoom plugin (anthropics/knowledge-work-plugins) mirrors that document, and its IDs vary in casing and detail, so they are best copied exactly.

Call Control shows the variation within three operations. The camel-case `engagementRecordingControl` is PUT `/contact_center/engagements/{engagementId}/recording/{command}` and controls an engagement's recording. Command control of a user is `userControl`, or POST `/contact_center/users/{userId}/commands`. By contrast, `Listuserdevices`, which is GET `/contact_center/users/{userId}/devices` and lists a user's devices, capitalizes only its first letter.

Engagement sub-resources are mixed as well. Each is a GET beneath `/contact_center/engagements/{engagementId}`: `ListAttachments` for `/attachments`, `getEngagementEvents` for `/events` and `getEngagementSurvey` for `/survey`.

The 10 operations of the Dispositions tag are consistent in casing. For dispositions, `listDispositions` and `createDisposition` map to GET and POST on `/contact_center/dispositions`, while `getDisposition`, `updateDisposition` and `deleteDisposition` map to GET, PATCH and DELETE on `/contact_center/dispositions/{dispositionId}`.

Disposition sets carry short IDs that do not reveal their parent resource:

```
listSets   GET    /contact_center/dispositions/sets
createSet  POST   /contact_center/dispositions/sets
getSet     GET    /contact_center/dispositions/sets/{dispositionSetId}
updateSet  PATCH  /contact_center/dispositions/sets/{dispositionSetId}
deleteSet  DELETE /contact_center/dispositions/sets/{dispositionSetId}
```

Each path in this briefing is relative to `https://api.zoom.us/v2`.